**Q: Canopy backlog: what does dragging an issue do?**

Dragging has two uses in the backlog that the Canopy build plan specifies. Moving an issue within the list reorders it by priority, and dropping it into a sprint plans it for that sprint. The plan, kept in Anthropic's archived riv2025-long-horizon-coding-agent-demo repository, also lets the backlog be grouped by epic, assignee or priority, and filtered with quick text search or an advanced filter. Users can select several issues for bulk actions, see story point totals, and view sprint sections that show capacity.